Rapid prototyping is how one Claude customer proves out its ideas for improving processes with data and AI. The guiding aim, called the company's "North Star," is driving value for its customers and for consumers. This account of Cox Automotive's approach to AI appears in Anthropic's case study and comes from the company's Chief Data Officer, Ben Flusberg.